# Four numbers to memorize for Claude Platform on AWS

Several rules on Claude Platform on AWS, the Anthropic-operated Claude offering accessed through an AWS account, hang on a single figure.

**6 hours.** A Claude Managed Agents session may run autonomously, receiving no user events, for this long. Past that point it needs reauthentication before it can go on. Sending any user-role event to the session reauthenticates it.

**1.1x.** This multiplier applies to pricing when inference runs in the US geography, which stays within US data centers. The other geography, Global, is billed at standard pricing and can route to any Anthropic-operated data center worldwide.

**4.6.** The `inference_geo` request parameter, which selects the geography, is supported on Claude 4.6 and later models. Send it to an earlier model and the response is a 400 error. This Python call is valid, because Claude Opus 5.6 is later than 4.6:

```python
from anthropic import AnthropicAWS

client = AnthropicAWS()
message = client.messages.create(
    model="claude-opus-5-6",
    max_tokens=1024,
    inference_geo="us",
    messages=[{"role": "user", "content": "Hello!"}],
)
print(message)
```

It pins inference to the US and therefore incurs the 1.1x multiplier.

**A day or more.** HIPAA readiness is enabled from the **HIPAA compliance** card in the Claude Console, and the card can take this long to appear once the organization has accepted its private offer. When it still hasn't shown up, or when the organization doesn't meet the requirements, the people to contact are the Anthropic account representative or the Anthropic sales team.